**Q: My TypeScript Agent SDK app keeps one streaming-input session open, and I add up `modelUsage` from every result. The token numbers come out far too high. What am I doing wrong?**

You are counting the same tokens several times. In a streaming-input session, the `modelUsage` field on `SDKResultMessage` (the final result message of a turn) is cumulative across turns, so each new result already contains what came before it. Take the value from the latest result and skip the addition.

```typescript
if (message.type === "result") {
  latestUsage = message.modelUsage; // replace, don't add
}
```

Resumed sessions carry history as well: when a `query()` call resumes a session, `modelUsage` also counts the per-model totals restored from that session's earlier calls.